**Rescheduling, pausing or stopping a Claude Tag routine**

A Claude Tag routine is a standing job that Claude runs for a Slack channel, and it is rescheduled, paused or stopped through an ordinary message to Claude. The message needs two parts: which routine you mean and what change you want. Anyone in the channel can send it. For example:

```text
@Claude disable the Friday rollup
```

```text
@Claude move the standup summary to 10am Pacific
```

The first message turns a routine off, and the second gives a routine a new time.